**The two repository lists on a Claude Tag Bundle**

A Bundle in the Claude Tag API (beta, for Claude Enterprise organizations only) describes repository access with a pair of fields. `repositories`, spelled `Repositories` in the C# and Go SDKs, is the write access list. `read_only_repositories` is the read-only list; Java and PHP call it `readOnlyRepositories`, and C# and Go call it `ReadOnlyRepositories`. If an update carries just one of these lists and an added entry would alter access that the Bundle already grants, the API answers with status `400`. An entry is "added" when a current read doesn't show it in that same list.